**One EFS workspace for everyone?**

**Q:** Simplest design I can think of: every approved Enterprise Frontier Safeguards (EFS) customer goes through our single EFS workspace on Claude Platform. Any reason that fails?

**A:** It works for only some of them, because the route depends on who holds the storage bucket. When your platform holds the bucket for a customer, their requests go through the workspace with EFS on. When a customer holds their own bucket, their requests go through that customer's linked workspace instead. Your router therefore needs to know the bucket holder for each customer. On both routes, include the customer's user profile ID in the `anthropic-user-profile-id` header, and never send protected health information to a workspace with EFS on.